**Q: Our security team uses Splunk. Is there any way to get admin activity out of Claude for Government and into it automatically?**

Yes, through the Claude for Government Compliance API. It is a read-only HTTP endpoint that gives your security tools a continuous feed of audit events about administrative activity across your organization, including sign-ins, role changes, key creations and seat assignments.

Your tools pull the data from the endpoint. The usual setup is a scheduled job that polls the Compliance API and forwards each event to your SIEM (security information and event management platform) or log management system. Splunk and Microsoft Sentinel are both examples of destinations for that feed. The API is aimed at organization owners, tenant administrators, and the security or compliance teams who connect Claude for Government to their agency's log platform.